**Decision guide: which CRM does a skill read?**

This guide follows crm-of-record.md in Anthropic's Small Business plugin (repository anthropics/knowledge-work-plugins). The "CRM of record" is the single customer system that the plugin's skills read for a business.

**Is exactly one CRM connected?** That one is the CRM of record. It makes no difference whether it is HubSpot, Monday.com, Salesforce or Zoho CRM, since the plugin treats the four as peers.

**Are two connected?** The decision belongs to the owner, who picks one in the router's Step 5 multiple-choice. The skill announces which CRM it is using and takes both the lead pool and the pipeline totals from that system alone.

**Could the skill merge both to be thorough?** The file rules this out, just as the plugin does for the ledger. A blend of two CRMs duplicates contacts, double-counts pipeline and puts one person on the call list twice.

**Does the chosen CRM show an auth banner?** A banner about authentication does not count as an outage. The skill should try one cheap read as a probe before it calls the CRM unavailable and falls back to CSV.

**Once the CRM is settled, where are the leads?** The answer depends on the system:

- In HubSpot, they are Contacts filtered by `lifecyclestage` = `Lead`/`MQL`.
- In Salesforce, they are rows of the `Lead` object with `IsConverted = false`, since converted leads persist and must be left out.
- In Zoho CRM, they sit in the `Leads` module, which is separate and not a stage on a contact.
- Monday.com has no lead object at all, and the crm-autopilot skill describes how a board serves as the CRM.